**`/goal` check-in limit**

The `/goal` command in Claude Code has check-ins on long-running background work. Version 2.1.246 put a cap on them for idle sessions: such a session starts at most three check-ins per goal. The cap is not final, because the user's next message allows three more check-ins.